An integration engineer at a logistics firm is writing a thin HTTP wrapper for looking up one customer's record in the Claude API. She needs to decide which headers her function should expose as arguments and what type to name for the result.

For the Claude API's Get User Profile endpoint, `GET /v1/user_profiles/{user_profile_id}`, the two listed headers are `anthropic-version` and `anthropic-workspace-id`. Both are strings and both are optional, so her wrapper can treat each as an argument that callers may omit. A version header looks like this:

```bash
-H 'anthropic-version: 2026-10-21'
```

What comes back is a `UserProfile` object, the record of an entity that a platform serves through the API, for instance an end-user of the platform's product. That object is the return type her function should declare.